**Q: A warning popped up on the preview screen while I was running a SCIM sync in Claude Enterprise, something about removing a lot of members. Can I just click through it?**

Don't click through yet. The SCIM sync preview in Claude Enterprise shows that warning when a sync would remove an unusually large share of your members. It exists to help you catch a misconfigured mapping before it removes people who should keep access.

Stop and confirm that the change is intentional before continuing. The preview appears before anything applies, so you can still cancel. If the removals are a surprise, cancel and check your identity provider directory and group mappings. An incomplete mapping is one possible cause, since members not included in a role group mapping are removed.